**Q: An agent owns the session, fine, but I'd like to know which human kicked it off. Does the Claude Compliance API record that for cloud sessions?**

Sometimes. On an agent-owned remote session (one where `user` is `null` and `agent_id` has a `cagt_` ID), `started_by_user` identifies the person who started it. The field is filled only when such a person is recorded, so a Claude Tag session can legitimately show `null` there, and your code has to allow for it.

The field plays no part on user-owned sessions, where it is always `null`; read `user` to identify the owner in that case. The remote session endpoints under `/v1/compliance/apps/sessions/remote` are available only to Claude Enterprise organizations, and coverage of some products is in beta.